Before writing a parser for a museum's staff training records, a developer wants to know what one record looks like and whether a curator could show up twice for the same Claude course.

Claude Academy enrollments, read through the Admin API, have nine top-level fields:

```json
{
  "type": "academy_enrollment",
  "id": "acen_01JABCDEFGHXYZ",
  "actor": {
    "type": "user_actor",
    "user_id": "user_01J3K4L5M6N7P8",
    "email_address": "sam@example.com"
  },
  "course_id": "acco_tk9do23ky8ac",
  "course_title": "Claude Code 101",
  "status": {
    "type": "in_progress"
  },
  "created_at": "2026-10-03T16:20:00Z",
  "updated_at": "2026-10-04T09:12:30.500000Z",
  "badge_issued_at": null
}
```

The `type` is `academy_enrollment`, `id` identifies the enrollment, `actor` says who it belongs to, and `course_id` and `course_title` name the course. Times are in UTC, so the museum's app converts them if it displays local time. A member has at most one enrollment in each course, which means the curator appears no more than once per `course_id`.